**Questions from a budget owner about an eval-driven Claude cost search**

*What is being searched?*
The search covers a grid for a Claude-powered app, with model tiers as rows and effort levels as columns. Each model and effort pair is a cell. A cell passes when its eval score clears a quality floor registered before the first round, and the passing cell currently held as best is the incumbent.

*What does the first run buy?*
The first probe is the entry cell, the highest cost-plausible new-generation tier at low effort. That one bounded probe tells you whether the workload is ordinary or frontier-hard. The regime decides whether a model upgrade works as a cost lever or as a quality lever.

*How quickly can the search find a winner?*
In a replay of a measured migration on an ordinary-workload eval, it took two cells. The entry cell cleared the floor at low effort, and the tier beneath it also cleared at low effort once the prompt was clean. The search would not have ended there. Its next probe is one more tier down, a cell the real program never tested.

*How does it avoid paying for useless runs?*
Once an incumbent exists, only cells projected to cost less than it are run. In the replay of a frontier-hard migration, this rule skips the mid tier's high-effort cell. The real program ran that cell and spent real money to discover that it was priced above the incumbent. A pruned cell is deferred, and it is re-admitted if the cost projections recalibrate.

*Will our search match these cases?*
They show the shape of results on representative benchmark evals. Re-measure on your own eval.